`download_completed` is the `state_changes` entry marking a finished download in a `browser_state` block of the Claude API's browser use tool (`browser_toolset_20260801`). It has `download_id`, `url`, and optional `path` and `size_bytes`, and belongs on the result of whichever call is running at completion. Include `path` only when another tool in the same environment, like the bash tool or `file_upload`, can read the file there. Otherwise `download_id` is the only identifier.

```json
{
  "type": "download_completed",
  "download_id": "dl-1",
  "url": "https://example.com/pricing/price-list.csv",
  "path": "/home/user/downloads/price-list.csv",
  "size_bytes": 48213
}
```